Mixing several end customers in one Claude API Message Batch attributes all of the requests to the same user profile, because the batch has one header that covers everything in it. Split batches by customer instead. A second pitfall affects OpenAI SDK compatibility: a `user_profile_id` placed in the body of a `/v1/chat/completions` request is ignored. Batches, compatibility calls and token counting all take the ID through the `anthropic-user-profile-id` header.